Each string in `allowed_domains` or `blocked_domains`, the lists that limit which hosts the Claude Managed Agents web tools can reach, must be a plain hostname. `example.com` is valid, while `https://example.com` (a scheme), `example.com:443` (a port) and `*.example.com` (a wildcard) are not. Letter case makes no difference to matching, and one trailing `/` is ignored.

```json
{
  "type": "web_fetch",
  "name": "web_fetch",
  "enabled": true,
  "allowed_domains": ["example.com"]
}
```